Andre's editor plugin is a Model Context Protocol (MCP) client. It shows stale settings after someone edits `config.json`, and it misses tools that the server adds. He wants to hear about exactly those two things.

One `subscriptions/listen` request in MCP 2026-07-28 covers both. It opens a long-lived channel for notifications outside any specific request:

```json
{
  "jsonrpc": "2.0",
  "id": "listen-1",
  "method": "subscriptions/listen",
  "params": {
    "_meta": {
      "io.modelcontextprotocol/protocolVersion": "2026-07-28",
      "io.modelcontextprotocol/clientInfo": {
        "name": "ExampleClient",
        "version": "1.0.0"
      },
      "io.modelcontextprotocol/clientCapabilities": {}
    },
    "notifications": {
      "toolsListChanged": true,
      "resourceSubscriptions": ["file:///project/config.json"]
    }
  }
}
```

`toolsListChanged: true` opts in to tool list changes, and `resourceSubscriptions` names the resource whose updates he wants. The `_meta` object carries the protocol version, the client's name and version, and its capabilities. The server MUST NOT send notification types that Andre's plugin has not explicitly requested.